A marketing director wants to reread a campaign brainstorm that a teammate had with Claude in the spring. An Owner sends her the organization's exported activity record, but the rows about chats show only long strings of letters and digits, with no titles or text.

That file is the Claude Enterprise audit log export, and it is working as intended. The title and content of chats and projects are not available in audit logs; only their unique identifiers are exported.

What she needs is a different feature, the data export, which makes chat inputs and outputs exportable. Primary Owners are the ones who can export chat inputs and outputs this way, so she should take the request to her organization's Primary Owner instead of asking for another audit log.